Every Friday, a construction project coordinator sends his manager a status update. He has described that manager and her preferred style in earlier chats with Claude, and he would like the drafting done as a handed-off task without repeating any of it.

Claude Cowork, where users hand Claude tasks, has shared one memory with chat since Anthropic's announcement of August 25, 2026. When Cowork runs a task in the cloud, what Claude remembers from his chats is available to it. Asked to draft an update for his manager, Cowork already knows who she is and how she likes updates written. The sharing runs in both directions: what comes up in Cowork carries back to chat. Anthropic says the result is "less re-explaining and more picking up where you left off."